Prompt cache pre-warming on the Claude API, a `max_tokens: 0` request sent ahead of real traffic, should be skipped for certain prefixes. If the prefix is small or below the cacheable minimum, the penalty of a cold write is negligible. If it varies per request or per user, nothing shared exists to warm. If many distinct prefixes would be warmed speculatively, each costs a ~1.25× write, and the total can exceed the value of the latency saved.